Lena pasted ten ticket categories and their descriptions into a prompt as one long paragraph, and even she struggles to see where one definition ends and the next begins. For its simple classifier, the Claude Cookbook guide "Classification with Claude" (May 19, 2024), whose Python code sets the model to `claude-haiku-5-5`, encodes the category definitions in XML. The stated reason is that this format makes the information easier for Claude to interpret, and encoding information in XML is a general prompting strategy. Each category gets a `<label>` tag for its name and a `<content>` tag for its definition. This shortened version shows the first one:

```python
import textwrap

categories = textwrap.dedent("""<category>
<label>Billing Inquiries</label>
<content> Questions about invoices, charges, fees, and premiums Requests for clarification on billing statements Inquiries about payment methods and due dates
</content>
</category>""")
```

Lena repeats the `<category>` block for each of her categories.